The `source` attribute of `anthropic_beta_plugin_marketplace`, a data source in the Anthropic Terraform provider, reports where a marketplace's Plugins come from. It is `manual` when Plugins are uploaded. It is `github`, `gitlab` or `public_git` when they are synchronized from the Git repository the owner connected, and nothing can be uploaded into a marketplace of that kind. A fifth value, `directory`, stands for Anthropic's own catalog, which this API does not list.

```hcl
data "anthropic_beta_plugin_marketplace" "example" {
  marketplace_id = "marketplace_..."
}

output "plugin_origin" {
  value = data.anthropic_beta_plugin_marketplace.example.source
}
```